**Design note: what secures an unattended hill-climbing loop**

In the `/claude-api hillclimb` workflow, an agent repeatedly edits a Claude-powered app and re-runs an eval. Some rounds are unattended, with nobody watching. A permission prompt in such a round would stall it, so before the first one the agent shows the user the exact eval runner command and asks them to allow it for the session.

That allowlist entry carries real weight, and the agent should say so. Anything the command executes runs under the user's standing approval, which makes the entry the security boundary of the loop. Two practices follow. The entry covers the one runner command and nothing wider, and the runner's dependencies are pinned, for example with a lockfile and `npm ci`.

The eval scaffold also has a harness-integrity gate, which is easy to mistake for a second boundary. It is a change detector. The runner hashes certain files and refuses to run when the hash has moved since the user last approved it. An agent that can already write anywhere the user can write is not stopped by the gate; the narrow scope of the allowlist entry is what provides that limit.

The gate's view is also partial. It does not cover `node_modules/`, it does not track interpreter or SDK versions, and it misses any other file that is not listed in `harness_paths` in `_state.json`. A user weighing the risk of unattended rounds should therefore examine the allowed command and its pinned dependencies first.